A chief operating officer at a logistics company has watched several departments start their own AI experiments. She wants one place where that software can be built and run, and she needs the whole company's activity to stay visible. While browsing the Claude Marketplace on claude.com, she finds Tines 3B, labeled an "Enterprise AI platform" and "Powered by Claude."

Its listing states the purpose in one line: "Build, deploy, and operationalize AI software securely, with enterprise-wide visibility and control." That covers three stages of work (creating the software, releasing it and running it day to day) and pairs them with oversight across the organization. Claude is the AI behind the platform, and Tines supplies the infrastructure and controls around it.